An organization can link only so many accounts on a given cloud through the Verification Portal for Claude Platform, and going further takes a request to Anthropic support or your account team. You may meet the same barrier while re-granting access to an existing link after a failed refresh, at the moment you click **Next**. Report that case to Anthropic support, stating that the account is already linked. Both times, the portal's wording is “Account limit reached”.